**What outlasts an organization's Claude Tag data**

The Claude app can remain installed in Slack, with its installation credential still stored, after the Claude Tag data for all paired workspaces is gone and Claude no longer replies. That state follows the deletion of the Claude organization, which doesn't uninstall the app. Removing the credential takes a separate uninstall in Slack, workspace by workspace. There is also no set expiry for certain records concerning a self-hosted Agent Proxy.